Noor has three jobs for Claude Code this week: a refactor across hundreds of files, a one-line typo fix, and a tricky algorithm where every step is hard. She wonders which would benefit from a stronger model checking in occasionally.

The refactor is the match for Claude Code's advisor tool, a second model that Claude consults at key moments. It fits long, multi-step tasks where most turns are routine but plan quality determines the outcome. Debugging a recurring error also qualifies, as do tasks that need an independent check before Claude declares them done.

The advisor adds less value on short tasks with little to plan, or where every turn needs the strongest model. For the typo and the algorithm, Noor switches the main model with `/model`. The advisor is deprecated and turns off in January 2027.